An Enterprise organization can keep another company's people from using Claude Tag in a shared Slack Connect channel. With the limit in place, their requests in existing threads are declined, and a new `@Claude` mention brings back a message visible only to the sender. The cost reaches your own workspace: any member whose role doesn't grant the **Claude Tag in Slack** capability is also shut out, in DMs as well as channels. An Owner enables this at **Claude's access > Channels > Slack**, on the **Advanced** tab, with the toggle **Restrict to roles with Claude Tag access**.